**Payroll-prep: what the skill is for and why it defers to the owner**

Anthropic's small-business plugin, published in the GitHub repository anthropics/knowledge-work-plugins, includes a skill called payroll-prep. Its job is to get a payroll run ready without anyone being shorted. It takes timesheets from Gusto, from QuickBooks Payroll or from an uploaded spreadsheet, adds up regular, overtime and PTO (paid time off) hours for each person, and stages the run so that the owner can approve it line by line before any money moves.

The design follows from a judgment about risk. The skill calls payroll the finance workflow with the least room for error. A wrong invoice gets corrected next week, whereas a wrong paycheck is a person who cannot cover rent, and it is the fastest way for an owner to lose a crew. The skill states its answer to that asymmetry in one line: "the machine assembles and checks, the owner decides."

That principle governs anomalies, meaning entries that look wrong. Missed punches, overtime spikes, rate changes, hires and terminations in the middle of a period, and hours off the schedule are always raised and never quietly corrected. After the owner runs payroll, the journal either posts to the ledger or goes to the bookkeeper.

The skill is meant to apply whenever payroll comes up at all. Its example requests include "run payroll," "check the timecards," "did everyone clock out" and "why is payroll so high this week." When the owner is worried about whether payroll clears, it is meant to follow another skill, cash-flow-snapshot.

In Claude Code, the plugin is installed with these commands:

```bash
claude plugin marketplace add anthropics/knowledge-work-plugins
claude plugin install small-business@knowledge-work-plugins
```